Claude API limits, meaning the spend limits and rate limits placed on an organization, serve several purposes. They mitigate misuse, manage capacity, cut down on unintentional overspend and keep the distribution of resources among users fair. Anthropic designs them to have as little impact as possible on common customer usage patterns. Each limit states the most usage that is allowed, and none of them is a guaranteed minimum.